The outage at Amara's logistics company has been contained and a first summary has gone out, but nobody yet knows why the order queue stalled. Her director wants the real cause, the evidence behind it, and a plan so the fix holds.

That deeper stage is the job of `incident-investigator` in the Rootly plugin for Claude. The plugin's listing describes it as a deep production-incident investigator for three kinds of work: root-cause analysis, evidence gathering and remediation planning. Its scope goes beyond the initial response brief, the first account of an incident. Amara would turn to it once the quick summary is done and she needs to trace the cause, collect supporting evidence and plan the remediation.